**Q: We're about to start offering Enterprise Frontier Safeguards to our customers on Claude Platform. Is the setup something we repeat per customer, and can we jump around in the steps?**

You prepare your organization once. Setting up to offer Enterprise Frontier Safeguards (EFS) on Claude Platform consists of accepting the EFS terms, checking that your organization has access, connecting your bucket, and creating the workspaces that carry your customers' traffic. Follow that sequence rather than skipping ahead, because some settings can't be undone after you apply them. For example, linking your internal organization (the one for your own use of Claude) in the Verification Portal is permanent, and so is attaching a customer-managed key.